**Claude Code Q&A: `forceLoginMethod` and the `Proxy-Authorization` header**

*I set up Claude Code for our team, so two login questions. Is there a way to skip the screen that asks how to log in? And a colleague says `apiKeyHelper` lost the ability to set the `Proxy-Authorization` header, which I'd like to confirm.*

On the first, Claude Code 1.0.32 added a setting called `forceLoginMethod`, which bypasses the login selection screen. On the second, your colleague is right. Version 1.0.37 removed the ability to set the `Proxy-Authorization` header through `apiKeyHelper`, and the removal applied equally to setting it through `ANTHROPIC_AUTH_TOKEN`.